**Risk register: sessions exposed by a redeploy of an older release**

Redeploying an old release of self-hosted Claude Managed Agents keeps every database record, yet individual sessions can still be damaged. This register ranks four risks for a return from 0.20.0.

**R1. Long Claude Haiku 4.5 history. Outcome: permanent.** On 0.16.x or earlier, a Claude Haiku 4.5 session holding more than 200,000 tokens of history ends for good at its next turn. Mitigation: complete any task that you need from such sessions while 0.20.0 still runs.

**R2. Large thread under a small memory limit. Outcome: permanent.** This applies on Kubernetes. The old server chart limits memory to 4 GiB, and under that limit a session with a thread above 512 MiB ends permanently. Mitigation: before deploying, set `server.resources.limits.memory` in the old server values file to the current limit. That limit is `6Gi` unless someone changed it.

**R3. Lost files. Outcome: depends on the platform.** When 0.16.x or earlier starts, sessions can lose their files. Recovery is available only on Docker Compose, so a Kubernetes team has no such fallback. Mitigation: copy the needed files before the redeploy on either platform.

**R4. Async tools. Outcome: failing turns.** A session that uses async tools can have its turns fail on the old release. Mitigation: let each one finish on 0.20.0, then archive it.

**Accepted without mitigation.** Scheduled deployments need no edit. They don't run again until the deployment is upgraded.